Success is defined first, ahead of all other planning, in the approach to campaigns taken by Anthropic's Marketing plugin. A good objective meets five tests abbreviated as SMART: it is Specific, Measurable, Achievable, Relevant, and Time-bound. Objective is the first of five framework parts, followed by Audience, Message, Channel, and Measure. The recommendation that every campaign rest on this framework appears in the planning reference of the plugin's campaign-plan skill.